You can step away from a Claude Code conversation even mid-response: an answer that Claude is still writing carries on after the conversation becomes a background session. You can also leave a final instruction on the way out, for example `/bg run the test suite and fix any failures`. The command for this is `/background`, shortened to `/bg`. It has an exception: during an active `/ship` or `/steward` watch, the session stays in the foreground and the reason is printed. Background sessions are listed in agent view, which is in research preview.